**Q: Can I see where a skill gets used, like chat versus Claude Code versus Excel, in one call?**

Yes. The Claude API's Get Skill Usage endpoint, `GET /v1/organizations/analytics/skills`, returns a `data` array of `BetaAnalyticsSkillActivity` rows, and each row carries separate metric objects by product. `chat_metrics` holds claude.ai activity, `claude_code_metrics` holds Claude Code activity, `cowork_metrics` holds Cowork activity, and `office_metrics` holds Office Agent activity. The Office object is split once more into `excel`, `outlook`, `powerpoint` and `word`, so a skill's Excel activity sits under `office_metrics.excel`. The endpoint is available to organizations on a Claude Enterprise plan, and your API key needs the `read:analytics` scope.

```
GET /v1/organizations/analytics/skills?date=2026-07-01
```